**Q: New to MCP tunnels on Claude Platform here. What's the preferred way for my server to authenticate to the Tunnels API, and does it need anything special?**

Programmatic access is the recommended option. The tunnel's setup component authenticates through Workload Identity Federation and then does three jobs for you: it fetches the tunnel token, generates a certificate authority (CA) and server certificate, and registers that CA with Anthropic.

The prerequisite is an OIDC identity provider on the host, for example a cloud VM metadata server or SPIFFE. A host that has no such provider can't take this path, so use the manual flow without programmatic access, in which you handle the token and certificates yourself. MCP tunnels are in research preview, with access by request.